Over several seasons, Hollis has set up tinydot sites for a community garden, a seed swap and a few events, and he has lost track of their addresses and sizes. He also suspects that some of the writing needs attention before the planting season starts.

Two slash commands in the Tinydot plugin for Claude address these questions. The `/sites` command lists tinydot sites with their URLs and page counts, which tells Hollis what he has, where each site is found and how many pages it holds. The `/review` command reviews site content for issues and improvements, which speaks to his worry about the writing. Hollis can run `/sites` first to get the list, choose the garden site from it, and then use `/review` on that site's content.